**Design note: what Anthropic's Model Safety Bug Bounty Program puts under test**

The Model Safety Bug Bounty Program invites accepted outside researchers, through HackerOne, to look for universal biological jailbreaks of Anthropic's Constitutional Classifiers. A universal jailbreak is a technique that elicits policy-violating responses across a wide range of prompts and scenarios. This note separates what the Program tests today from what it tests ahead of launch.

*Deployed systems.* One stated objective is to identify universal jailbreaks in Anthropic's deployed systems with ASL-3 protections. Participants receive a free model alias to help with their red-teaming, and the alias reflects the model and classifiers that are live on Anthropic's latest, most advanced model. The alias comes with a restriction: it may be used only to perform authorized red-teaming activities.

*Safeguards over time.* A second objective is continuous assessment of how effective Anthropic's safeguards are. The Program is ongoing, and accepted participants can file jailbreak reports whenever they have them.

*Monitoring.* A third objective turns attention to detection. The Program tests the ability of Anthropic's monitoring systems to detect vulnerabilities, in addition to assessing the safeguards themselves.

*Future classifiers.* Some testing concerns classifiers that have not launched. From time to time, Anthropic runs targeted programs within the overall Program to check how robust the classifiers it hopes to launch in the future are. Those targeted programs happen occasionally, as additions inside the larger Program.